**How does the Claude MongoDB RAG notebook get at its tokens? I don't see keys pasted into the code.**

It reads them from Google Colab secrets. The Claude Cookbook tutorial "How to build a RAG system using Claude and MongoDB" (March 6, 2024) imports `userdata` from the `google.colab` module, which gives the Python notebook access to environment variables stored in Colab secrets. Here is the import, followed by the way the notebook fetches the Hugging Face token:

```python
from google.colab import userdata

hf_token = userdata.get("HF_TOKEN")
```

The VoyageAI key is fetched the same way, with `userdata.get("VOYAGE_API_KEY")`. Store your values in Colab secrets under those names so that the lookups find them.